A developer building a help-center navigator wants Claude to say "click that link" without guessing at pixels. She isn't sure who gives page elements their names or who remembers them.

In the browser use tool on the Claude API (`browser_toolset_20260801`), those names are element references, and her executor, the code running Claude's browser calls, owns them. They appear as tags in `read_page` and `find` output:

```text
link "Getting started" [ref_2]
textbox "Search docs" [ref_3]
```

Claude passes one back as a target, `{"type": "ref", "ref": "ref_2"}`, on a later click, `hover`, `scroll_to`, `form_input`, or `file_upload` call. It can also send one as the `ref` parameter on `read_page` to read a subtree.

Her executor assigns each reference, keeps a mapping to the underlying node (an accessibility-node ID, a stored selector, or equivalent), and acts on that node when the reference comes back.